A purchasing clerk at a children's hospital compares supplier websites all day and would like Claude's help right in her browser. She finds that it isn't enabled for her account and files a ticket. The hospital's Claude Enterprise organization has HIPAA enabled.

She is asking for Claude in Chrome, which is off by default in organizations that have enabled HIPAA. An Owner can turn it on in **Organization settings > Claude in Chrome**.

Whoever handles the ticket needs to know the coverage limit. Claude in Chrome is available to use in Claude Enterprise, but sending data to third parties through it isn't covered under Anthropic's Business Associate Agreement (BAA), the agreement for its HIPAA-ready services. Administrators who enable Claude in Chrome are responsible for ensuring that their workforce uses it in compliance with applicable legal obligations.